**Which SEO fixes give the most for the least work? I assumed title tags would top the list.**

Title tags don't top it. The seo-ai-visibility audit checklist in Anthropic's Small Business plugin rates fixing titles and meta descriptions as medium impact and small effort, the same rating it gives publishing llms.txt. Three fixes earn high impact with small effort: unblocking accidentally disallowed crawlers, correcting wrong or contradictory facts, and adding schema.org structured data. Small effort means one file or one field in under an hour. The remaining high-impact fixes differ in effort. Claiming and completing business listings is medium effort, rewriting thin or unanswering content is large effort, and the effort to fix JavaScript-only content varies.